**Screening a connector feature idea against Claude's MCP support**

Before designing a feature for an MCP (Model Context Protocol) server aimed at Claude, a developer should ask what protocol capability it relies on. Skills over MCP and file transfers are carved out as exceptions to Claude's lack of support for advanced or draft capabilities. A feature shouldn't be built if it needs any other capability in that category, and the same goes for one that needs sampling or resource subscriptions, since Claude has no support for those yet.